**I reworded a `SKILL.md`. Will my agent keep running the old skill version?** *The agent's own file hasn't changed at all, so I figured I need to touch it somehow.*

Leave the agent file alone. When a file references a skill or an agent by relative path, `ant apply` pins that reference to the version it just applied. Suppose `agents/reviewer.md` contains:

```yaml
skills:
  - ../skills/pr-summary
```

After you edit `skills/pr-summary/SKILL.md`, a single `ant apply` run uploads the skill and updates the reviewer agent to point at the new version.

Agent references behave the same way. If a deployment file has `agent: ../agents/reviewer.md`, editing `reviewer.md` updates that deployment in the same run, along with every other Claude API resource in the project that references the agent.